**The `skills` option**

`skills` is an option of the Claude Agent SDK for TypeScript that controls which Skills are loaded into the main session. Its type is `string[] | 'all'`. Version 0.2.120 added it, matching the Python SDK. Version 0.2.133 then deprecated passing `'Skill'` in `allowedTools` and directed developers to this option.

```ts
const someSkills = { skills: ['my-skill'] };
const everySkill = { skills: 'all' };
```